The Pasteapp plugin in the Claude marketplace, a local MCP server bridge for Paste, is made by Paste Team ApS, whose website is https://pasteapp.io. Its listing shows the developer tier as Verified. That tier applies to plugins from developers whose identity Anthropic has verified, so the label on Pasteapp means that Anthropic has verified the identity of Paste Team ApS.